**Can't I name any Claude model as a fallback?**

*I assumed so, but the Claude API rejects my `fallbacks` entry as "not a valid fallback target."*

Each requested model has its own list of permitted fallback models. In server-side fallback (beta `server-side-fallback-2026-07-01`), which retries refusals on another model, a bad target produces this 400 `invalid_request_error`:

```text
'{entry}' is not a valid fallback target for '{model}'. See this model's `allowed_fallback_models` on GET /v1/models/{model}.
```

Three situations cause it: the entry's model isn't on the requested model's list, the entry repeats the requested model itself, or you lack access to the entry's model. Retrieve the requested model with the beta through GET `/v1/models/{model}`, read `allowed_fallback_models`, and pick a name from there.